**Troubleshooting questions after a move to Claude Sonnet 5**

Anthropic published notes for developers migrating from Claude Sonnet 4.6 to Claude Sonnet 5. They explain several surprises that can follow the switch.

*Why does a request with a thinking budget return a 400 error?*
A 400 error means that the request was rejected. Claude Sonnet 5 no longer supports manual extended thinking with `budget_tokens`. The feature was removed, and using it produces that error.

*The request has no `budget_tokens` setting but still gets a 400. What else could cause it?*
Look at the sampling parameters. On Sonnet 5, a non-default value for `temperature`, `top_p`, or `top_k` also returns a 400 error. One non-default value among the three is enough to trigger it.

*Why did the token count rise when the prompt did not change?*
Sonnet 5 uses a new tokenizer, the component that divides text into tokens. For the same text, it produces about 30% more tokens. A passage that was counted at 10,000 tokens before the migration would come to roughly 13,000.

*How much text can Claude Sonnet 5 take in?*
Its context window is 1M tokens. Because the new tokenizer yields more tokens for identical text, inputs that were sized with older counts should be measured again against that window.

*How long can a response be?*
Claude Sonnet 5 has 128K max output tokens. This output limit is a separate figure from the 1M token context window.